The **Linked account** setting appears when you create a Developer API key (the key that calls Claude) in the Claude Console, and it decides which type of key you get. There are three outcomes. Selecting yourself gives a personal key. Selecting a service account gives a service account key. Selecting **Not linked** gives a workspace key, which is a legacy type.